**Q: One of our members left a laptop on a train. How do I kick them out of all their Claude for Government sessions, and will that leave a record?**

Use **Sign out everywhere**. Claude for Government release 2026.09.16.1 added it to each member's row menu on the Users page. Find the member on that page, open the menu on their row, and choose **Sign out everywhere**, which ends all of that member's sessions. The action does leave a record: the Compliance API, which returns activity events, records it as `user.sessions_revoked`. Keep in mind that release 2026.10.14.1 changed the Compliance API to return only the most recent 30 days of activity, so look for the event within that window.